"Invest in evaluation before prompts" is the Kepler team's best practice on testing, published in Anthropic's April 30, 2026 article about Kepler, the maker of Kepler Finance. It calls for automated pipelines that check Claude's output against known-correct answers at every stage. Each stage should be tested independently, and the full pipeline should also be tested end-to-end. The team explains the priority this way: "In finance, a silent regression is how you lose a client permanently."